**Q: First week after our Claude Cowork launch. I was going to send a "look how many people tried it" email. Thoughts?**

Shift the focus from who tried it to what they got back. In week 1 after launching Claude Cowork, highlight specific tasks that users successfully delegated, and emphasize the deliverable they received, not merely the fact that they used Cowork. A story about a colleague who handed off a task and returned to a formatted report shows others what delegation looks like.

Alongside that, share early usage tips and quick wins, and surface early success stories from pilot users or champions, the enthusiastic adopters supporting each department. Include a reminder about training resources and the support channel in that week's communications too.